Bringing data in, adapting it, augmenting it, translating it, localizing it, combining it and generating it each have a matching tool: `import_dataset`, `run_dataset_adaptation`, `augment_dataset`, `translate_dataset`, `localize_dataset`, `combine_datasets` and `generate_dataset`. An eighth tool, `list_invent_domains`, goes with Invent, the synthetic data feature. Claude gets this set of dataset tools from the Adaption plugin in the Claude marketplace.